To get AI-written code that matches an existing pattern or style, a developer can hand over an actual sample rather than describe the goal abstractly. Pasting code alongside "Follow this existing API pattern" or sharing a style guide alongside "Use this coding style" gives the tool clearer direction than abstract requirements do. The advice comes from Anthropic's guide to adopting agentic tools like Claude Code, "How to scale agentic coding across your engineering organization."